**Step 4 of skill-creator: editing for another Claude**

Step 4 of the skill-creator skill, "Edit the Skill," applies to both newly generated and existing skills. The guide, which lives in the financial-analysis plugin of Anthropic's financial-services repository, asks the author to remember that the skill is being created for another instance of Claude to use. It should therefore include information that is beneficial and non-obvious to Claude. The author considers what procedural knowledge, domain-specific details, or reusable assets would help that other instance execute the tasks more effectively.